The NIH/FDA protocol template bundled with the clinical-trial-protocol skill in Anthropic's anthropics/healthcare repository explains how to order eligibility criteria when a trial has more than one study population. Protocol writers are asked to define the common inclusion and exclusion criteria first. The specific inclusion and exclusion criteria for each subpopulation then follow those common criteria.